A team that has built a useful Claude Code subagent, such as a code reviewer or a database query validator, may want it available to other teams or in other projects. Distributing the subagent with a plugin does that. A different need arises when a subagent must work with tools or data outside Claude Code, and that access comes from MCP servers.